**Fields of a `service_account_workspace_member` entry**

An entry of type `"service_account_workspace_member"` is what List Service Account Workspace Members, a beta Claude API endpoint, places in its `data` array. In the example 200 response for `GET /v1/organizations/workspaces/{workspace_id}/service_accounts`, the entry has six fields: `created_by_actor_id`, the boolean `implicit`, `service_account_id`, `type`, `workspace_id` and `workspace_role`.

```json
{
  "created_by_actor_id": "created_by_actor_id",
  "implicit": true,
  "service_account_id": "service_account_id",
  "type": "service_account_workspace_member",
  "workspace_id": "workspace_id",
  "workspace_role": "workspace_admin"
}
```